The tres-asc845-swap-reprice-skill in the TRES Finance plugin for Claude Code, which reprices swap legs under ASC 845, has an error-handling rule for locked periods. If a subtransaction falls in a locked period, Claude is to warn the user. The user must then carry out three actions in order: unlock the period via `deleteLockedPeriod`, apply the changes, and re-lock the period via `createLockedPeriod`.